**Q: I'm new to this. Claude's response switched models partway through, and I'd like to show which model took over. Where do I find that?**

Read the `to` field of the `fallback` block. In a beta Messages API response (`POST /v1/messages`), a content block with `type: "fallback"` marks where one model declined and another continued. Its `to` field, a `BetaFallbackInfo` object, names the fallback model that produces the content following the block:

```json
"to": {"model": "<canonical id of the fallback model>"}
```

`to.model` is always the canonical id, never an alias. The sibling field `from` differs here, since it echoes whatever `model` string you sent when the requested model is the one that declined. When a response has several `fallback` blocks, each block's `to` describes the content after that block.